Switching to a claude.ai copy doesn't work for every Claude Code user leaving the deprecated `claude-community` marketplace. Some sign in another way than with a claude.ai account, some plugins have no copy on claude.ai, and some fail to sync. In those situations, install the plugin from a different catalog first, then turn off the old copy from the shell:

```bash
claude plugin disable <plugin>@claude-community
```

The catalogs to search are the plugin author's marketplace and Anthropic's official one, `claude-plugins-official`.